One item on the discussion agenda of the MCP Security Interest Group is already under way rather than open: it is marked "In progress", and the group's facilitators champion it. The item concerns how vulnerabilities in SDKs for the Model Context Protocol (MCP) are disclosed, and the group lists it as SDK vulnerability disclosure.